# Questions about MCP Apps in conversations without Claude's side panel

**Can an MCP App rely on the side panel?**
No. The side panel, which shows an app's view (a rendered instance of its UI) beside the conversation on the web and in Claude Desktop, isn't available in every organization or conversation. An app should keep working without it.

**How does a developer test for access?**
Take a view that supports the `fullscreen` display mode. Reload Claude on the web or the main Claude Desktop window, open the app in a conversation that has the unified Claude experience, and see whether Claude shows an expand button above the inline view. A missing button means that the organization may not have access.

**What is the unified Claude experience?**
It combines chat and Cowork. An account whose message box asks the user to pick **Chat** or **Cowork** doesn't have it.

**How can users enlarge the view when there's no panel?**
The view should keep a full-screen button of its own. Where the side panel isn't available, a `fullscreen` request made from a click or key press in the view opens it full screen, provided that Claude offers that mode. With the MCP Apps SDK in TypeScript:

```ts
expandButton.addEventListener("click", async () => {
  await app.requestDisplayMode({ mode: "fullscreen" });
});
```

**How does the view know whether Claude offers the mode?**
It reads `hostContext.availableDisplayModes` before showing the button, because a requested mode must be in that list. Claude puts `inline` and `fullscreen` there, or only `inline` where views can't leave the conversation, such as a chat in its own Claude Desktop window.